**Q: I took a tool out of the `tools` list halfway through a conversation, and Claude Sonnet 5.6 is still calling it. What's the right way to retire a tool?**

Use a `tool_removal` block, which is in beta. Simply omitting the tool from a later Messages API request isn't reliable on Claude Sonnet 5.6, for two reasons. First, dropping a tool mid-conversation is treated as an edit to earlier turns, and such edits can return errors on this model. Second, even in cases where the request goes through without an error, Claude Sonnet 5.6 might go on calling the tool you left out, which is the behavior you're seeing.